# Four mistaken beliefs about SPIRE and Claude API federation

Teams that authenticate to the Claude API through Workload Identity Federation with SPIRE present JWT-SVIDs, which are SPIFFE workload identities in signed JWT form. These assumptions come up during setup, and each is wrong.

**"The key endpoint has to live at the trust domain's hostname."** It does not. A trust domain such as `spiffe://prod.example.com` bounds what appears in `sub`. An issuer URL such as `https://oidc-discovery.prod.example.com` is the location from which Anthropic retrieves signing keys. The two are chosen independently.

**"Fetching a token once at startup is enough."** Out of the box, SPIRE gives a JWT-SVID a lifetime of 5 minutes. A workload that keeps calling the Claude API therefore needs continuous rotation. spiffe-helper, a sidecar utility, handles this by refetching the JWT-SVID from the SPIRE Agent socket before the current one expires.

**"A very long lifetime removes the need to rotate."** Anthropic's token-exchange endpoint refuses an identity token whose lifetime is greater than the maximum configured on the federation issuer, and that maximum is 1 hour by default. With the default in place, a token issued for 8 hours is rejected. SPIRE Server's `default_jwt_svid_ttl` must stay at or under the maximum, and so must any lifetime override on an individual registration entry. Moving to another vendor does not avoid the check, because it covers every SPIFFE implementation.

**"Registration entries can only be made from the command line."** A registration entry maps a workload's runtime selectors to its SPIFFE ID, and `spire-server entry create` is one way to add it. A Kubernetes cluster that runs spire-controller-manager can instead declare the entry as a `ClusterSPIFFEID` custom resource.